**`client.messages.create()` raises `ValueError` on my big non-streaming request. Anthropic Python SDK. Why?**

One cause is the SDK's check on long requests. When a non-streaming request is expected to run longer than approximately 10 minutes, the Python SDK raises a `ValueError`.

There are two ways to disable that error. You can pass `stream=True`, or you can override the `timeout` option, either on the client or for the individual request:

```python
# Request level
client.with_options(timeout=1200.0).messages.create(...)

# Client level
client = Anthropic(timeout=1200.0)
```

Streaming deserves a look first for long jobs, since some networks may drop idle connections and leave a non-streaming request without a response.